**Worked example: choosing an Anthropic Go SDK version for a Managed Agents project**

A team is writing a Go service on Managed Agents, with a few direct API calls on the side. They list what they want from `anthropic-sdk-go` and look up when each item was added.

*Agent configuration.* They plan to set `url_sources` in the `web_fetch` tool config, which dates from 1.79.0 (2026-10-07). Workflows, multiagent configuration and thread status filtering came in 1.80.0 (2026-10-09), and `execution_identity` on agents in 1.81.0 (2026-10-14). The running minimum is 1.81.0.

*Model discovery.* At startup the service queries `/v1/models`. Release 1.79.0 supplied lifecycle stage fields with a filter, `line` on model objects, and capability entries for web search, code execution and the `disabled` thinking type. Seeing `between_tools` in the capabilities' thinking types takes 1.82.0 (2026-10-15), which raises the minimum.

*Conversations.* Support for message threads was added in 2.2.0 (2026-10-23), which moves the team onto the 2.x line.

*Session failures.* The session error types `tool_use_limit_reached_error` and `compaction_limit_reached_error` arrived in 2.5.0 (2026-11-02).

*Models.* `claude-haiku-5-5` was added in 1.79.0, along with typed computer and browser toolset tool calls, so it changes nothing. `claude-fable-5-2` and `claude-mythos-5-2` were added in 2.8.0 (2026-11-09).

The answer is 2.5.0 if the team needs only `claude-haiku-5-5` from that model list, and 2.8.0 if it wants the release that added the other two.